**Q: My MCP client throws an error whenever a server challenges for a scope that isn't listed in `scopes_supported`. The challenge has to be a subset of that list, right?**

No, and that check should be removed. In Model Context Protocol (MCP) authorization for HTTP transports, version 2026-07-28, the scopes in a server's `WWW-Authenticate` challenge MAY relate to `scopes_supported` (a field of the server's Protected Resource Metadata document) in any way. They can match it exactly, be a subset, be a superset, or form an alternative collection that is neither a strict subset nor a superset. Clients MUST NOT assume any particular set relationship between the two. A challenge for `files:read` is legitimate even when `files:read` is missing from `scopes_supported`.